Adding a component to a Jira Cloud project takes five body fields: `project`, `name`, `description`, `leadAccountId` and `assigneeType`, sent to `POST /rest/api/3/component`. Adding a version takes seven: `projectId`, `name`, `description`, `startDate`, `releaseDate`, `released` and `archived`, sent to `POST /rest/api/3/version`. The two calls name the project differently, with `project` for components and `projectId` for versions. These body shapes are listed in the jira-api skill's reference in Anthropic's claude-tag-plugins repository.

```
POST /rest/api/3/component   # project field: "project"
POST /rest/api/3/version     # project field: "projectId"
```